# A Sequence for Getting an MCP App Widget to Look Right

A widget is the interactive HTML that an MCP app (an MCP server with UI resources) renders in an iframe in chat. These four stages draw on Anthropic's `build-mcp-app` skill in the `mcp-server-dev` plugin.

**Stage 1: preview in a browser.** Serve the widget HTML at a plain GET route, replacing the bundle placeholder with a fake `ExtApps` shim. This avoids quitting and relaunching Claude Desktop.

```ts
app.get("/widget-preview", (_req, res) => {
  const shim = `globalThis.ExtApps={applyHostStyleVariables:()=>{},App:class{
    constructor(){this.h={}} ontoolresult;onhostcontextchanged;
    async connect(){const p=new URLSearchParams(location.search).get("payload");
      if(p)this.ontoolresult?.({content:[{type:"text",text:p}]});}
    getHostContext(){return{theme:"light"}}
    sendMessage(m){console.log("sendMessage",m)} updateModelContext(){}
    callServerTool(){return Promise.resolve({content:[]})} openLink(){} downloadFile(){}
  }};`;
  res.type("html").send(widgetHtml.replace("/*__EXT_APPS_BUNDLE__*/", shim));
});
```

The shim's `connect()` passes the `payload` query parameter to `ontoolresult`, so a normal tab and ordinary devtools are enough.

**Stage 2: even out the images.** If the data source returns wildly varying aspect ratios, rewrite each image server-side to a predictable variant (e.g. square-bounded) before fetching it for data-URL inlining. A container with a fixed `aspect-ratio` and `object-fit: contain` then centers everything.

**Stage 3: follow the host theme.** On the widget's `App` instance, read `app.getHostContext()?.theme` once `connect()` has run, and handle `app.onhostcontextchanged` for live changes. Put colors in CSS custom properties, override them in a `:root.dark {}` block, toggle `.dark` on `<html>`, and set `color-scheme`. Turn off `mix-blend-mode: multiply` in dark mode, where it makes images vanish.

**Stage 4: check the iframe console in a host.** The skill ranks content security policy (CSP) violations as the #1 cause of silent widget failure: a blank rectangle, with no error in the main console. The place to debug them is the iframe's own devtools console.